**`user_profile_id` in Create External Storage**

`user_profile_id` is an optional parameter of the Claude API's beta Create External Storage method (`anthropic-beta: efs-2026-10-01`). It binds the newly registered bucket to a user profile, and the binding can't be changed later. Bound storage can be attached only to Workspaces that have this profile. The bucket's setup must also name the same ID.

```json
{
  "provider_config": {
    "type": "aws",
    "account_id": "111122223333",
    "bucket_name": "acme-safety-retention",
    "region": "us-east-1"
  },
  "user_profile_id": "uprof_01SDCCSbTxrXDpWc1phhtcfK"
}
```